Credentials that exist at the moment access is cut off don't expire early. AWS credentials run for their 1-hour role session, an identity token lasts 10 minutes from when it was issued, a Google Cloud credential lasts the period Google Cloud granted, and an authorization server's access token follows the `expires_in` it came with. Claude itself drops a gateway immediately and a cloud role or authorization server in about a minute. The action that starts this is removing the connection under Federated agent access in the Claude Tag console.